**Offering a list of regions with a default**

A remote Model Context Protocol (MCP) server with regional endpoints at `https://api.example.com/{region}/mcp` can list three regions and make `us-east-1` the default. For the preview MCP Registry, the `{region}` URL template variable in `server.json` expresses this through `choices` and `default`, alongside `description` and `isRequired`; variables also accept `isSecret`.

```json
"variables": {"region": {"description": "Deployment region", "isRequired": true, "choices": ["us-east-1", "eu-west-1", "ap-southeast-1"], "default": "us-east-1"}}
```